No shell, no SSH and no on-call engineer are needed to run the live part of an Agent Battle session, Anthropic's workshop in which Claude Managed Agents drive Minecraft bots. Opening the scoring window, resetting the leaderboard and keeping track of connected players are all tasks for a web admin panel. The single prerequisite is an event server that has been deployed at a stable public URL. That claim comes from the presenter runbook, the file HOST.md in the agent-battle folder of anthropics/cwc-workshops.